In Anthropic's claude-for-legal repository, the Law Student plugin's `bar-prep-questions` skill lists California among the jurisdictions that run a state-specific bar exam instead of the Uniform Bar Exam (UBE). As the skill describes it, California's own exam consists of the GBX, essays with California-specific subjects, and a Performance Test. The California-specific subjects it names are Community Property, CA Civil Procedure/Evidence distinctions, and CA Professional Responsibility.